An access token with the `org:admin` scope is one of several credentials that can read a Claude Console organization's IP allowlist through the beta Admin API endpoints. A Console Admin API key also works for reads. So does a personal key or service account key, provided that it is not scoped to a workspace and its linked account has the admin role. Replacing the list is narrower: it takes an access token.